**Q: What sort of how-to questions can Claude field about Rave EDC or Data Connect once Medidata is connected?**

Questions like these go to the Platform Help service of the Medidata connector, which gives Claude access to Medidata's Knowledge Hub documentation and FAQs and is open to all Medidata platform users. Examples include:

- "How do I create a derived dataset in Data Connect?"
- "How do I configure edit checks for Rave EDC?"
- "When is the last release of Clinical Data Studio and what features did it include?"
- "We need to import external lab data into Data Connect. How do I do this and ensure alignment with our SOPs?"

The last example combines Medidata's documentation with your own standard operating procedures.